**Q: I'm new to trial coordination. I assumed a "protocol deviation" only meant skipping or changing a procedure written in the protocol. Is that how Anthropic's clinical trial protocol skill uses the term?**

The skill's definition is broader than that. The clinical-trial-protocol skill in Anthropic's life-sciences repository defines a protocol deviation as "Any departure from protocol procedures, inclusion/exclusion criteria, or good clinical practice." Departing from a written procedure is one of three kinds. A departure from the inclusion/exclusion criteria, which determine who is eligible to enroll, also counts, and so does a departure from good clinical practice (GCP). This definition opens Section 10.10 Protocol Deviations in the protocols the skill drafts, ahead of the split into major and minor deviations.